**I ran `/ip-legal:takedown --send` and the draft looks finished. I assume I can just submit it to the platform now?**

No. The takedown skill in Anthropic's claude-for-legal ip-legal plugin has Claude end the in-chat preview of a send-mode notice with a reviewer-facing note that says otherwise: "This is a draft DMCA notice for attorney review, not a notice ready to send. Sending it is a sworn statement with §512(f) exposure. A licensed attorney reviews, edits, and takes professional responsibility before submission. Do not send this unreviewed." Section 512(f) is the provision that creates liability for knowing material misrepresentations in a notice. The closing note appears in the chat preview only, so you will not find it in the notice file itself.